**I look after a whole book of bonds and I'd hate to go through them one by one. If I use the LSEG plugin for Claude, do I have to price each bond separately?**

No. The Portfolio Review workflow of the LSEG plugin for Claude prices an entire bond portfolio. In one step, it also aggregates the portfolio's risk metrics, projects cashflows and runs scenario analysis. Portfolio Review is listed under Fixed Income & Rates, next to Bond Relative Value, which examines a single bond to judge whether it is rich or cheap.